**Reading port information from Claude Tag Activity Feed events**

*So I've got two odd ones. One domain entry's event lists no ports at all, and another lists fewer than we configured. Did both get mangled?*

Both fit normal behavior. A domain entry that matches every port is reported with an empty `ports` field, which explains the first. For the second, look at `ports_truncated`, which is `true` when a long list of ports was cut from the event. Be careful with emptiness if your organization uses a customer-managed encryption key or couldn't be checked for one, because rule events then leave out details of the change. Reading the domain entry settles any doubt. This applies to `ccr_agent_proxy_rule_created` and `ccr_agent_proxy_rule_updated`. The Claude Tag API is a beta for Claude Enterprise organizations only.